Results of a Claude API Message Batch can come back in any order: the result for `req-2` may appear before the one for `req-1`. Pairing them with requests by array position is therefore unsafe. PHP SDK code matches on the identifier given to each request at creation, which a result entry exposes as the property `customID`.

```php
foreach ($client->messages->batches->resultsStream($batch->id) as $entry) {
    if ($entry->customID === 'req-1') {
        echo $entry->result->type, "\n";
    }
}
```